The `/compliance-check` skill is defined in `legal/skills/compliance-check/SKILL.md` in Anthropic's GitHub repository anthropics/knowledge-work-plugins. It runs a compliance check on a proposed action, product feature, marketing campaign or business initiative, and it surfaces the regulations that apply, the approvals that are required and the areas of risk. The skill belongs to the Legal Productivity Plugin, which serves in-house legal teams. That plugin is designed primarily for Cowork, Anthropic's agentic desktop application, and it also works in Claude Code.